To document the charts for an equity research report in one place, Anthropic's initiating-coverage skill (equity-research plugin, financial-services repository) has Claude produce a plain text file named `chart_index.txt`. Its three lists cover 4 mandatory, 25 required and 10 optional charts. This happens at Step 5 of Task 4, the chart generation task, through the Python function `create_chart_index()`. Inside it, the lists `required_charts` and `optional_charts` hold file names with titles, and loops write them out:

```python
f.write("25 REQUIRED CHARTS:\n")
for chart in required_charts:
    f.write(f"  {chart}\n")

f.write("\n10 OPTIONAL CHARTS (for 26-35 total):\n")
for chart in optional_charts:
    f.write(f"  {chart}\n")
```